**Confused beginner here. The plugin upload went through, I can copy its ID, and yet attaching it to a Bundle in Claude Tag gives me a 400. Did I copy it wrong?**

Probably not, if the error code is `plugin_not_available` and you uploaded moments ago. The message reads:

```text
plugin_ids: names a Plugin that is not available to the organization
```

The Claude Tag API (beta, Claude Enterprise only) can refuse a plugin right after its upload, so wait until the plugin's content scan finishes and then retry. When the upload wasn't recent, the error means that an added ID names no plugin you can add. The rejected IDs are in `error.details.plugin_ids`; check each one against the conditions for adding plugins.